`organizationAnnouncement` ("Organization announcement") is an object-type managed-configuration key in Claude Desktop on 3P, supported since version 5.1231.0. It shows everyone a single message from the organization, and each person can close it. The feature is off unless the key is set. The message is signed "From" followed by the value of `deploymentDisplayName`, the key that holds the name users see for the organization, or else "From your organization".